Keeping session control apart from the media itself is the goal behind how Zoom streams meeting data to an outside server. Handshakes, start/stop commands and heartbeats travel over a signaling socket to Zoom's Signaling Server, called the control plane. Audio, video and transcript data travel over a media socket from Zoom's Media Server, called the data plane. The partner-built Zoom plugin in anthropics/knowledge-work-plugins documents this arrangement as the two-phase WebSocket design of Zoom RTMS.